# Planning memo: sorting April 2026 Claude Platform announcements by action

Written April 15, 2026 for an engineering team whose products call Claude Sonnet 4 and Claude Opus 4 on the Claude API.

**Act now: model deprecations.** On April 14, Anthropic announced the deprecation of `claude-sonnet-4-20250514` (Claude Sonnet 4) and `claude-opus-4-20250514` (Claude Opus 4). Retirement on the Claude API is scheduled for June 15, 2026, about two months after the announcement. Inventory every job that names either ID and finish moving it before that date. Long-document jobs on Claude Sonnet 4 have an earlier deadline, because the 1M context beta (`context-1m-2025-08-07`) for that model and Claude Sonnet 4.5 ends on April 30, 2026.

**Evaluate: Claude Managed Agents.** This beta launched on April 8. It is a fully managed harness in which Claude runs as an autonomous agent, with secure sandboxing, built-in tools and server-sent event streaming. A trial would use the API to create an agent, configure a container and run a session. All of its endpoints need the `managed-agents-2026-04-01` beta header.

**No action: Claude Mythos Preview.** Announced on April 7 as part of Project Glasswing, it is a gated research preview meant for defensive cybersecurity work. Entry is by invitation only, so it is not a migration target for our general workloads.

**Editor's note on replacements.** Anthropic's recommended targets for the two deprecated models are:

| Deprecated model | Migrate to |
|---|---|
| Claude Sonnet 4 | Claude Sonnet 4.6 |
| Claude Opus 4 | Claude Opus 4.8 |

Claude Sonnet 4.6 also covers the long-document jobs, since it supports the 1M token context window at standard pricing without a beta header.